**Q: Git Bash dies instantly under srt's MXC backend and I can't find a crash record anywhere. What's going on?**

This is a known limitation of the MXC backend in the Anthropic Sandbox Runtime (srt). Anything built on the MSYS2 runtime (`msys-2.0.dll`) crashes at startup with `0xC0000005` inside a BaseContainer, the MXC container in which this backend runs commands, and Windows writes no crash record for it.

The affected programs include Git Bash (`bash.exe`, `sh.exe`), the Unix tools in Git for Windows' `usr\bin`, and git hooks or aliases that run through `sh`. Native `git.exe` works. Use cmd or PowerShell as the shell with this backend.